Players of an online tabletop adventure wait on a blank panel until the narrator's whole scene arrives. The developer, who calls Claude over plain HTTP through Google Cloud, wants the text delivered as it is written and keeps searching the request for the switch.

With Claude Models on Google Cloud (Google managed), the offering that Google operates within Agent Platform, the place to look is the end of the endpoint URL. The suffix differs by request type:

| Request type | URL ends in |
| :---- | :---- |
| Regular | `:rawPredict` |
| Streaming | `:streamRawPredict` |

The narration call therefore goes to the Agent Platform URL ending in `:streamRawPredict`. The game's item-naming call, which needs one finished reply, stays on `:rawPredict`. In either case the URL also names the model, so a cURL body leaves out `model`.